Priya manages a small product studio and is about to bring on a freelance designer. A colleague suggested a particular role in the studio's Claude organization, but Priya wants to know what holding that role actually allows before she agrees.

The endpoint that answers her is List RBAC Role Permissions, in the Claude API's beta organization API. It lists the permissions that an RBAC Role grants. The request is a GET, with the role's ID filling the `{rbac_role_id}` path parameter and `/permissions` appended:

```
GET /v1/organizations/rbac_roles/{rbac_role_id}/permissions
```

The final `/permissions` segment matters. The same path without it is Get RBAC Role, which retrieves the role itself by ID, while this longer path returns the list of what the role grants.